**`No project was given` in Claude Code. Provider is Claude Models on Google Cloud (Anthropic managed). Fix?**

Put your Google Cloud project ID in the environment variable `ANTHROPIC_GOOGLE_CLOUD_PROJECT`, then restart Claude Code.

The variable can go in the `env` block of your user settings file, `~/.claude/settings.json`, alongside the other variables for this provider. For a single shell or a CI job, set it in that environment instead. In the settings file, with your own project ID replacing `my-project-id` and your own workspace ID replacing the `wrkspc_` value, the block looks like this:

```json
{
  "env": {
    "CLAUDE_CODE_USE_ANTHROPIC_GOOGLE_CLOUD": "1",
    "ANTHROPIC_GOOGLE_CLOUD_PROJECT": "my-project-id",
    "ANTHROPIC_GOOGLE_CLOUD_WORKSPACE_ID": "wrkspc_01ABCDEFGHIJKLMN"
  }
}
```

After the restart, the `GCP project` line in `/status` should name your project.